**Exercise: find four mistakes in a Ruby batch collector**

The snippet below uses the Claude Ruby SDK to gather the results of a Message Batch, a set of Claude API requests processed together. The array `tickets` holds the inputs in the order they were submitted, and `done` is a hash of finished replies. Find four mistakes before reading the answers.

```ruby
client.messages.batches.results_streaming(batch.id).each_with_index do |entry, i|
  result = entry.result
  if result.type == "succeeded"
    done[tickets[i]] = result.message
  elsif result.type == :errored
    puts result.error.type
  end
end
```

**Answers**

1. The first branch never runs. Result types, like batch statuses, are Symbols in Ruby, so the string `"succeeded"` can't match. The same slip breaks a status check written as `== "ended"` in place of `== :ended`.
2. Matching by the index `i` attaches replies to the wrong tickets. Results come back in any order, and `entry.custom_id` is what identifies the request behind each one.
3. Every succeeded message is filed as done. The `:succeeded` type also covers replies that were refused or cut off, so `result.message.stop_reason` has to be examined before a reply counts as complete.
4. The error lookup is one level too shallow. An errored result carries its error type at `result.error.error.type`.

A corrected version keeps the stop reason next to each message for that check:

```ruby
client.messages.batches.results_streaming(batch.id).each do |entry|
  result = entry.result
  if result.type == :succeeded
    replies[entry.custom_id] = [result.message.stop_reason, result.message]
  elsif result.type == :errored
    puts "[#{entry.custom_id}] #{result.error.error.type}"
  end
end
```